A business school student has two modeling assignments due, one valuing a public carmaker from projected cash flows and one laying out a buyout of a software firm. She has added the Financial Analysis plugin from the Claude marketplace but is unsure how to phrase her requests. The plugin's listing offers example prompts for both kinds of model. The DCF Model example, where DCF means discounted cash flow, reads:

"Build a discounted cash flow model for Tesla with a 5-year projection"

The LBO Model example reads:

"Structure an LBO for a $2B enterprise software company at 6x EBITDA"

The first names a company and a projection length. The second gives a company size, a sector and a multiple of EBITDA. She can follow the same pattern with her own assignment's details.